While tracing authentication in the Anthropic Python SDK, a developer named Wen notices something puzzling. Several platform clients inherit from the main `Anthropic` class, yet they don't look for credentials the way the main client does. She wants to know what keeps the inherited lookup from applying to them.

The answer in the CLAUDE.md guide of anthropics/anthropic-sdk-python is `_is_base_client()`. It keeps subclasses of `Anthropic` off the first-party credential chain. The guide names the subclasses concerned:

- `AnthropicAWS`
- `AnthropicFoundry`
- `AnthropicGoogleCloud`

The stated reason is that these clients have their own auth. So although each of the three is a subclass of `Anthropic`, the first-party credential chain isn't used for it, and `_is_base_client()` is the place where Wen will find that separation made.